# Worked Example: Two Join Failures Traced to Credentials

A developer is embedding a Zoom meeting with the Meeting SDK's Web Component View, and the join does not work. Before any deep debugging, she opens the "Meeting SDK Web Component View 5-Minute Preflight Runbook", which is intended for that moment. It ships with the Zoom plugin at `partner-built/zoom-plugin` in Anthropic's knowledge-work-plugins GitHub repository. The file is a recommended convention, not a required skill file; `SKILL.md` is the skill's entrypoint.

She starts by listing what the runbook says the integration needs. It needs the Meeting SDK app's Client ID and Secret. It needs a Meeting SDK signature/JWT that the backend generates. It needs the `meetingNumber` and password that identify the meeting, and, for host start flows, a ZAK when needed.

**First failure: a 401.** Her first attempt returns a 401. The runbook's fast decision tree groups 401 and signature errors together and names three places to look: the backend signature claims, time skew, and a mismatch in app credentials. She therefore reviews the claims her backend puts in the signature, checks for time skew, and confirms that the Client ID and Secret are the right ones.

**Second failure: a visible UI with no join.** After the 401 is resolved, the Meeting SDK interface loads but still cannot join. The decision tree treats this as a separate branch, caused by a wrong role, ZAK or password field, or by invalid meeting data. Because her flow has a host starting the meeting, she checks the role and the ZAK, then the password field, and then the meeting data, including `meetingNumber`.